Two complaints reach the developer of a language-tutoring app built on Claude Opus 5.5. Some learners dislike the pause before the first word appears. Others dislike how slowly a long grammar explanation fills the screen once it has started.

Fast mode, which a Messages API request turns on with `speed: "fast"`, targets the second complaint only. Its benefit applies to output tokens per second (OTPS), the rate at which the answer is generated, which can be up to 2.5x higher than at standard speed. It does not apply to time to first token (TTFT), the wait before output begins. The developer should therefore not count on fast mode to shorten the opening pause. Fast mode is compatible with streaming messages, and streaming is where the OTPS gain is most visible, which suits explanations that learners read as they arrive.